# How to turn a fallback credit `reason` into a next step

After a Claude model refuses a request, fallback credit (beta) lets you retry on another model with a token so the conversation isn't cached at your expense twice. The result of the redemption comes back in `usage.fallback_credit`. Of the four betas that produce tokens, only `fallback-credit-2026-07-01` provides this object.

**Step 1: find the object.** A streamed response delivers it twice, in `message_start` and in the final `message_delta`. It reports on that one response, so read it separately for each retry.

**Step 2: look up the reason.** This Python table pairs each returned value with its remedy:

```python
NEXT_STEP = {
    "body_mismatch": "restore the difference, or leave out the added assistant message",
    "variant_fields_present": "remove the fields in remove_to_redeem",
    "continuation_only": "add the refused content",
    "invalid_target_model": "use a permitted fallback model",
    "wrong_organization": "retry from where the refusal came",
    "wrong_workspace": "retry from where the refusal came",
    "wrong_platform": "retry from where the refusal came",
    "temporarily_unavailable": "send the same request again",
    "expired": "cannot redeem",
    "reprice_unavailable": "nothing to change",
    "not_enabled": "nothing to change",
}
```

**Step 3: understand the cause.** `body_mismatch` points to a field, message or beta that differs from the refused request. `variant_fields_present` says the fallback model doesn't accept some settings. `continuation_only` means server tools ran and the retry didn't continue the response. `invalid_target_model` means the chosen model isn't permitted as a fallback for this refusal, and the three `wrong_` values mean the token was issued somewhere else.

**Step 4: act within 5 minutes of the refusal.** `temporarily_unavailable` means the token couldn't be checked. `expired` means the 5 minutes have passed or a single-use token can't be used. The last two entries describe a request served with no credit, and they occur in both `strict` and `best_effort` mode.